**FSIG scope: data lineage, citation and data handling**

The Financial Services Interest Group (FSIG) in the Model Context Protocol (MCP) community covers two data-related topics. Data lineage and citation concerns how clients can trace financial data returned through MCP back to where it originated and preserve citations when presenting it. Data handling examines what information a client needs when a tool result includes data that carries usage or redistribution restrictions.